**We have new engineers starting soon. I figured a guide for them only needs to explain how to set up their machines. Would the documentation skill in Anthropic's Engineering plugin agree?**

It would call that one quarter of the job. In the `documentation` skill of the Engineering plugin (GitHub repository anthropics/knowledge-work-plugins), environment setup is the first of four items for an onboarding guide. The guide should also describe the key systems and how they connect, present common tasks with walkthroughs, and say who to ask for what. A setup-only guide therefore leaves out three of the items the skill lists. The phrase "onboarding guide" is one of the skill's triggers.